Connecting to api.griffin31.ai is the job of a connector that comes packaged with two skills in a Claude marketplace plugin. Those skills are get-started, used when an engineer says hello or starts work on a tenant, and remediate, used when the engineer asks for recommendations to be fixed. Both the connector and the plugin that contains all three pieces carry the name Griffin31.